How publishers authenticate to the official MCP Registry for Model Context Protocol (MCP) servers (through GitHub OAuth, GitHub OIDC, or DNS/HTTP verification), who owns a namespace, which tools support moderation, and how the community flags entries are related concerns. The charter of the MCP Registry Working Group groups them under one heading, Publishing & Trust, and places all of them within that group's scope.